No person can get through all the events of a long agent session, so the reading can be handed to Claude. In Claude Managed Agents (beta), you can do this with a job that stays apart from the sessions under review and processes their events once they have been written. Such a job is called an offline reviewer. The prompt, the setup steps, and working code are in the Claude Cookbook security review recipe at https://platform.claude.com/cookbook/managed-agents-cma-agent-security-review.